**Q: We install our Claude Desktop configuration file with a script and never set `remoteFileDownloads`. Are downloads from SSH hosts still limited?**

No, a script-installed file alone doesn't keep them limited. For third-party deployments, Claude Desktop v6.6395.0 (2026-11-17) changed `remoteFileDownloads`, a beta setting. When it's unset, it allows all but blocked file types from SSH hosts and WSL in Code.

Some ways of managing the app keep it `limited`: device policy for the app, a configuration server, Admin Console, or managed Claude Code settings. A script-installed file isn't one of them. To keep the restriction in your setup, set `remoteFileDownloads` to `limited` in that file.